**Channel, PR, standup, wiki: what goes where when sharing Claude Code examples?**

The Claude Code champion kit, Anthropic's guide for people who promote the tool within a team, pairs each place with a purpose and a format. A `#claude-code` or general engineering channel suits discoveries and prompts, posted as a screenshot with one or two sentences. Pull-request descriptions show the approach on real code that reviewers are already reading, and a single line is enough. Standups or weekly updates normalize usage with leads and skip-level managers through one sentence on one concrete outcome. The team wiki holds durable patterns, custom skills and `CLAUDE.md` examples, written as a short page and linked from the channel topic so people can find it.